Lena runs operations for a sales team and asks her engineer for a chat notice that names the call that just began and offers a button for joining it. He wants a model for the message itself.

The webhook example in the Zoom plugin's LLM-powered Team Chat bot use case, from the anthropics/knowledge-work-plugins GitHub repository, supplies one. When a `meeting.started` event arrives, it makes this call:

```javascript
await sendChatbotMessage(channelJid, accountId, {
  body: [
    { type: 'message', text: `Meeting "${payload.object.topic}" has started!` },
    {
      type: 'actions',
      items: [
        { text: 'Join Now', value: `join_${payload.object.id}`, style: 'Primary' }
      ]
    }
  ]
});
```

The body has two elements. A `message` element announces the start, taking the meeting's name from `payload.object.topic`. An `actions` element holds a single "Join Now" button in `Primary` style, and its value, `join_${payload.object.id}`, carries the ID from the event payload.